**Q: I can't predict what people will ask my Claude-powered app to do, so I can't script the steps. What should I build?**

Build an agent. With the Claude API, an agent is the better choice when you're not sure exactly what task or task parameters you'll give to Claude. You provide a goal and a set of tools, and Claude figures out how to complete the goal using those tools. The alternative, a workflow, solves a specific problem through a predetermined series of calls to Claude, so it fits when you can picture the exact steps or when your interface restricts users to a set of tasks. Neither holds in your case.